Each month an independent bookshop runs an agent on the Claude API that reconciles shelf counts with supplier invoices, calling one tool after another. The owner sees a motionless panel and often restarts the job, thinking it has frozen.

For an agent UI like this, the suitable display option is progress notes: short remarks that some Claude models write between tool calls. They stream according to the `display` field on the thinking configuration, which decides what the user receives while the model thinks. A readable summary, by contrast, is the option intended for chat UIs.

Not every model writes these notes, so the developer confirms in Claude's thinking documentation that the agent's model does, and which value to set. Where it does not, a status line naming the current tool fills the same gap from the application's side.